# Questions about Claude for M365 when Office supplies no Entra ID sign-in

These answers apply to third-party platform deployments of Claude for M365 without a Claude account sign-in, where the add-in identifies users through the Microsoft Entra ID sign-in in Office.

**Why would Office not supply the sign-in?**
Office builds without support for nested app authentication cannot provide it at all. Other builds fail to provide it from time to time.

**Which identity does the add-in use then?**
It first uses the identity hash saved in local storage from the last time Office supplied the sign-in. When Office has supplied none since that local storage was created, it uses a per-installation identifier, which is the random device identifier sent with model requests, feature-flag requests, and usage events.

**Do two people on one device keep separate histories?**
Ordinarily they do: someone else who signs in to Office on the device sees their own conversations, not the previous user's. Without the Entra ID sign-in, both can resolve to one identity and see one shared list.

**Why is the "Learn my writing style" button missing in Claude for Outlook?**
The Outlook writing style guide has no per-installation fallback. With neither a Claude account sign-in nor an Entra ID identity Office can read, there is no per-user key to mark a guide with. The add-in therefore hides the button, learns nothing from sent mail, and does not send a style guide that an earlier version built.

**Can the user still steer the writing style?**
Yes. Text typed into the Writing style field continues to work.